**Q: Can Claude just grab a token from my MCP server's auth provider with `client_credentials`? No user, no login.**

No. Claude's connector authentication doesn't support the machine-to-machine `client_credentials` grant, in which a token is issued with no user involved.

The consent-gated alternative is Anthropic-held client credentials, the type named `oauth_anthropic_creds`. You create an OAuth client for Claude in your authorization server and enter its client ID and secret in the developer portal. Despite the similar name, this isn't a userless flow: Anthropic uses the credentials only to exchange tokens for consenting users, and those users see your standard OAuth consent screen when they connect. This type works with a Universal URL or Multiple URLs listing, but not with a URL pattern.